# Worked example: one forwarded email under label blocking in Claude for Outlook

Dana's company is on an Enterprise plan and blocks one Microsoft Purview sensitivity label, so the Claude add-ins for Excel, PowerPoint, Word, and Outlook do not read documents or email that carry it. Dana is signed in with her account in the company's Claude organization. A colleague forwards her an email. The original message had the blocked label, and the forward does not have it.

**The body.** The forward quotes the original message. Label blocking leaves quoted text in a forward, reply, or draft uncovered unless that item itself has a blocked label, so this quoted text is not protected.

**A PDF with the blocked label.** Claude does not read it. Attached PDFs and Office files in current formats are checked.

**`schedule.xls`.** The email is not blocked, so this attachment gets no check. Older `.doc`, `.xls`, and `.ppt` attachments on an unblocked email all go unchecked.

**A photo, a text file, an archive, and an attached email.** None of these kinds has a label check of its own, and neither does the cloud link at the bottom of the message.

**A current-format workbook without the blocked label.** Its own label is checked and passes. It contains a formula that points to another workbook, plus an embedded file. Label blocking does not extend to embedded and linked content, which means embedded files, links, and formulas or fields that point to other files. That stays true when Dana opens the workbook with Claude for Excel.

Of everything in the message, label blocking stopped only the PDF.